**Q: How does Claude know a skill applies before it has read the skill?**

Through the YAML frontmatter in the skill's `SKILL.md` file. Anthropic's "Complete Guide to Building Skills for Claude" describes a three-level loading system called progressive disclosure, and the frontmatter is its first level. That level is always loaded in Claude's system prompt. Its job is to provide just enough information for Claude to know when each skill should be used, without loading all of the skill into context. The full instructions sit one level down, in the body of `SKILL.md`, and they come in only when Claude thinks the skill is relevant to the current task.